**Q: A teammate told me Slack search can filter by emoji reaction, not just by attachments. Is that real?**

Your teammate is right. Among the content filters in the slack-search skill, from the partner-built Slack plugin in anthropics/knowledge-work-plugins, is `has::emoji:`, which finds messages carrying a specific reaction. It is written with two colons after `has`. The skill lists four other content filters beside it:

- `is:thread` returns only threaded messages.
- `has:pin` returns pinned messages.
- `has:link` returns messages containing links.
- `has:file` returns messages with file attachments.